**Leftover store directories under `/mnt/memory/`**

A leftover store directory is what remains under `/mnt/memory/` when a self-hosted Claude Managed Agents worker (`EnvironmentWorker` in the Python, TypeScript or Go SDK) is killed before its teardown. Remove that directory before the next session that attaches the same memory store, since the worker refuses a work item if the store's path is occupied. Any edits in the directory that had not been synced are lost.